**I expected to fetch a Zoom Rooms calendar resource with nothing but its resource ID. That should work, shouldn't it?**

The resource ID alone isn't enough, because calendar resources in the Zoom Rooms Calendar API are nested under a calendar service, so the path also needs a `serviceId`. The Zoom plugin for Claude lists four resource operations:

```
GET    /rooms/calendar/services/{serviceId}/resources                # getCalendarResourcesByServiceId
POST   /rooms/calendar/services/{serviceId}/resources                # addACalendarResourceToCalendarService
GET    /rooms/calendar/services/{serviceId}/resources/{resourceId}   # getCalendarResourceById
DELETE /rooms/calendar/services/{serviceId}/resources/{resourceId}   # deleteACalendarResource
```

The first lists a service's resources and the second adds a resource to the service. The third gets one resource by ID, and the fourth deletes it. The base URL for all four is `https://api.zoom.us/v2`.